**I ran `claude agents --json` in Claude Code and my finished background jobs aren't there. I also only care about one repo. Any flags?**

Two flags cover this. Completed background sessions are left out of the default output, and `--all` brings them in. To narrow the list, pass `--cwd <path>`, which keeps only sessions that were started under that directory.

```bash
claude agents --json --all
claude agents --json --cwd <path>
```

Without `--all`, the JSON array holds sessions with a running process plus `working` or `blocked` background sessions that have none. The `claude agents` command belongs to agent view, Claude Code's screen for background sessions, which is in research preview.